Tomás keeps a profile file for his crop-monitoring startup's Claude account, and it contains both `organization_id` and `workspace_id`. He wants a shorter Terraform file, so he plans to delete those two arguments from the provider block and let the profile supply them.

That won't work with the Anthropic Terraform provider, which reads its `organization_id` and `workspace_id` arguments only from the provider block. The settings of the same names in a profile file belong to the credential and do a different job: a profile's `workspace_id` names the workspace to sign in to. The federation environment variables `ANTHROPIC_ORGANIZATION_ID` and `ANTHROPIC_WORKSPACE_ID` likewise belong to the credential and don't fill in the arguments.

Tomás keeps both lines in the block:

```hcl
provider "anthropic" {
  organization_id = "00000000-0000-0000-0000-000000000000"
  workspace_id    = "wrkspc_00000000000000000000000"
}
```